# Troubleshooting: A Federation Rule Covers Different Workspaces Than Expected

**Symptom.** The Claude API compliance activities feed (GET `/v1/compliance/activities`) shows an OIDC federation rule created with a single `workspace_id`, yet the rule's workspace coverage does not match that one workspace. A federation rule lets tokens from a registered external identity provider authenticate as a service account, a user or an OAuth app.

**Check 1: the flag on the creation activity.** Open the `platform_federation_rule_created` activity and read `applies_to_all_workspaces` before `workspace_id`. The workspace ID only identifies the workspace the rule references, when one was set. Both fields can be set at once, and in that case `applies_to_all_workspaces` wins: the rule covers every workspace in the organization.

**Check 2: workspaces enabled or disabled separately.** An activity of type `platform_federation_rule_workspace_added` means a rule was enabled for a workspace, and it carries `federation_rule_id` and the `workspace_id` that was enabled. Its counterpart, `platform_federation_rule_workspace_removed`, means a rule was disabled for a workspace.

**Check 3: later edits.** Look for `platform_federation_rule_updated` activities with the same `federation_rule_id`. The optional `updates` array lists changes, each with a `type` naming the changed field, a `previous_value` and a `current_value`. For this symptom the relevant types are `applies_to_all_workspaces` and `workspace_id`. The remaining possible types are `attributes`, `description`, `match_audience`, `match_claims`, `match_condition`, `match_subject_prefix`, `name`, `oauth_scope`, `target_id`, `target_lookup_attr`, `target_type`, `token_lifetime_seconds` and `unspecified`.

The `activity_types[]` query parameter narrows the feed to the types under review:

```
GET /v1/compliance/activities?activity_types[]=platform_federation_rule_workspace_added
```

A page can hold fewer than `limit` activities while `has_more` is `true`, so continue paging until `has_more` is `false` before concluding that an activity is missing.